End-of-file on standard input is the primary graceful-shutdown signal for a server on the Model Context Protocol (MCP) stdio transport, and it is the only portable one. Specification version 2026-07-28 says servers SHOULD exit promptly when their standard input is closed or when reads return end-of-file. A server that honors this signal reduces the need for the client to terminate it by force.